**Q: A teammate lost a token that we added to a Claude Tag Bundle. Can I read it back by listing the Bundle's credentials through the Claude API?**

No. List Bundle Credentials, one of the beta Claude Tag endpoints in the Claude API, returns a Bundle's credentials without any secret. You can use it to see which credentials belong to the Bundle (the named set of access that Claude can use in a Slack channel or a Slack workspace), but the secret values are absent from the response. Get Bundle won't help either, since `GET /v1/organizations/claude_tag/bundles/{bundle_id}` doesn't return what the Bundle grants at all.